# Case study: two identical request bodies, two different tool sets

A team running an agent on the Claude API relied on preserved thinking, in which earlier `thinking` blocks are replayed and the API verifies that the conversation before each block is unchanged. That verification is the prefix check. One afternoon, conversations already in progress began failing it, and the team worked through four suspects.

**The rebuilt `tools` array.** A refactor had changed the order in which tools were listed, with every definition intact. This was ruled out, because the check matches tools by name as a set and position carries no meaning. The same refactor had added one tool with `defer_loading: true`. Nothing had referenced that tool yet, and under that condition the addition is harmless too.

**The new serializer.** Object keys now came out alphabetically, and some numbers appeared as `1.0` where they had been `1`. Neither key order nor that number format counts as a difference.

**Context editing.** The long conversations used it, so the API was altering context on its own side. The check runs against the request as the client sent it, which puts server-side compaction, context editing, thinking clearing and API-injected text outside its view.

**A header.** The deployment had switched on a beta for code execution partway through the live conversations. Request headers are normally not part of the compared prefix, and the team had skipped them for that reason. The exception is a beta that makes the API inject a tool server-side, such as code execution or the web-search fallback: it changes the tool set although the body is the same. This was the cause.

The team now records beta headers next to each captured request body, so that such a change shows up in review.